"Turn your clips and photos into finished videos" is the tagline of a plugin for people who want to make visual media without leaving Claude. With it, a user can create videos and images, edit them, and render them in Claude. The plugin appears in the Claude marketplace on claude.com under the name Picsart Media Studio.